Not every bash call from Claude contains something to execute: sometimes Claude asks for the shell session to be reset. Code that handles the Claude API's `bash_20250124` tool therefore tests for a reset request before anything else, performs the reset, and answers with a string confirming it. Only when no reset was requested does it execute the command and send back the combined stdout and stderr. The two cases appear in `tool_use.input` as `{"restart": true}` and `{"command": "<string>"}`.